Threads, replies, media and group chats are all supported when an AI agent sends and receives messages from its own phone line in Claude. The tools involved include `send_message` and `get_messages`, along with `get_conversation` and `list_conversations`. They make up part of the messaging capability of AgentPhone, a connector found in the Claude marketplace.